When generation is cheap, taste and domain judgment turn into the real leverage. That argument comes from a Code with Claude session that draws on a scientist-founder's experience of building BioKEA's biodiversity discovery stack with Claude, and that also goes through the patterns that worked in the build. Its title is "Claude can code, experts still matter: building BioKEA's biodiversity stack."